**Study Notes: Three Select Partners in the Claude Marketplace**

Select is one of the tiers used on the Claude marketplace's Service partners page. The six firms shown under that heading are 10Clouds Financial Institutions, 10K Advisors, 28Stone Consulting, 3Pillar Global, A.Team and Accedia. These notes cover three of them, as each describes itself.

**10Clouds Financial Institutions**
- Clients: The company serves financial institutions and e-commerce organizations.
- Service: It says it helps those clients deploy Claude-powered solutions in production, such as AI agents, AI workflows and agentic commerce solutions.
- Means: It works through AIConsole, its proprietary platform, and a team of 100+ AI, banking and technology experts.

**3Pillar Global**
- Clients: The firm works for high-growth companies.
- Service: It provides technology consulting together with full-lifecycle software development.

**A.Team**
- Service: The company builds what it calls intelligence systems.
- Claims: It says these systems embed into a client's existing workflows, learn from the client's decisions, and get smarter with every business cycle.

**Points to keep apart**
Two Select partners have names that begin with "10." 10Clouds Financial Institutions is the one with the AIConsole platform, and 10K Advisors is a separate firm. Among the three firms profiled here, only 10Clouds Financial Institutions names Claude, a platform and a team size in its description.